Prompt caching on Claude Platform saves the internal working state that Claude builds from a prompt before it generates a response. The step that builds this state is called prefill, and Anthropic describes it as the expensive part of handling input. The saved state is the key–value, or KV, cache. When a later request starts with the same prefix, Claude reads that state back instead of recomputing it, and such cache reads are billed at a fraction of the full input price.